# Review checklist: three requests in the research-desk workshop

Three requests in Anthropic's research-desk workshop for Claude Managed Agents (cwc-workshops repository) have a definite shape: two session events and one Skills API upload. This checklist covers each.

**The analyst kickoff (Act 3, TODO(workshop-6), `src/lib/sessions.ts`)**

- The event type is `user.define_outcome`.
- It includes the task description.
- It includes the rubric text.
- It sets `max_iterations`.

The workshop's stated purpose is to swap "send a message and hope" for "declare what done looks like and let the grader hold the line."

**The skill upload (Act 4)**

- The request is a multipart `curl` POST to `https://api.anthropic.com/v1/skills/<skill_id>/versions`.
- The headers are `x-api-key`, `anthropic-version: 2023-06-01` and `anthropic-beta: skills-2025-10-02`.
- The upload folder matches the `name` in SKILL.md, which is `edgartools-sec-data`.
- The form field reads as follows:

```bash
-F "files[]=@skills/edgartools/SKILL.md;filename=edgartools-sec-data/SKILL.md"
```

**The dispatch reply (Act 5, TODO(workshop-7), `src/lib/orchestrator.ts`)**

`dispatch_analysts` is the custom tool through which the head-of-research agent asks for filing analysts, and the app's server carries it out.

- The handler watches the head's stream for `agent.custom_tool_use` naming `dispatch_analysts`.
- It runs the analysts and compiles their scorecards.
- It sends them back in a `user.custom_tool_result`.
- The result is matched by the id of the tool-use event.
- `npm run dev` is restarted after the change, since the orchestrator is a long-lived in-process watcher.

Until that result is sent, the head's session remains idle at `requires_action`, with the platform waiting on the server's code.